**Q: The dispatcher in openshell-policy must run with my own Anthropic credential, since it handles all the sessions, right?**

No, the dispatcher never holds it. In Anthropic's openshell-policy quickstart, your own credential is what creates Claude Managed Agents agents and sessions, and `start.sh`, the script that launches the dispatcher, drops it.

The reviewer service, which decides on rules that agents propose, needs your credential only in `claude` mode or to send interrupts, as do the `stop` and `resume` commands. The other two credentials inherited from the `../openshell` demo stay where they were: the environment key remains on the sandbox host, and each sandbox's workload holds only the token for its own session.